Short token lifetimes mean that one shell line gets reused during hands-on work with Anthropic's Admin API. It first moves the `org:admin` OAuth token from the `ant` CLI's `admin` profile into the environment, and it is run once more whenever a request comes back with status 401. `ANTHROPIC_BASE_URL` is unset beforehand so that no proxy or gateway sees the token. The command that supplies the value is `ant auth print-credentials`:

```bash
export ANTHROPIC_AUTH_TOKEN=$(ant auth print-credentials --profile admin --access-token)
```